**Your own access can be what stops the attach**

When a customer-managed encryption key (CMEK) won't attach on Claude Platform on AWS, the gap may lie with the person doing the attaching. Being able to describe the key is not sufficient. A principal that can describe it but cannot encrypt or decrypt with it falls short of the requirement. Confirm that the principal you're signed in as has been given `kms:DescribeKey`, `kms:Encrypt` and `kms:Decrypt` on that key.